**Authorizing environment creation and deletion as an Owner**

Creating or deleting a Claude Code self-hosted environment through the API calls for the credentials of an account with an Owner role. The feature is in public beta for Team and Enterprise plans. That account signs in through `claude auth login`, and each CI run pulls the current claude.ai OAuth access token out of Claude Code's credential storage. Don't save a copy, since the CLI rotates the token and a 30-day cap applies to the refresh grant. The value read this way is the admin token, `$ADMIN_TOKEN`.